Foundry users who want to summarize early turns and keep the last few verbatim need to know who hosts their deployment, because the two hosting options list different models. Claude Opus 5.6 and Sonnet 4.6, for instance, are listed only for hosting on Anthropic. The shorter list holds Claude Haiku 5.5, three Sonnet models (5, 5.5, 5.6) and three Opus models (4.8, 5, 5.5). It describes keep-tail compaction, in beta on the Messages API, for Microsoft Foundry (hosted on Azure).